**I want one user turn holding an image, a document and my question. They're different Rust types, so how do they share an array?**

Convert them as you build the array. In the Anthropic Rust SDK (in beta), `MessageParam::user` accepts an array of content as well as a plain string. Call `.into()` on every `ImageBlockParam` and `DocumentBlockParam`, and write the text with `ContentBlockParam::text()`, which needs no conversion:

```rust
let question = MessageParam::user([
    ImageBlockParam::from_url("https://example.com/photo.jpg").into(),
    DocumentBlockParam::from_file_id("file_abc123").into(),
    ContentBlockParam::text("How do these compare?"),
]);
```

The result is a single user message for Claude containing an image from a URL, a document from an uploaded file, and the question. Pass it to the `MessageCreateParams` builder with `.messages([question])`.